A support engineer at a scheduling startup keeps seeing different Zoom web addresses in customer logs and wants a list of which country each one belongs to.

The API Architecture reference in the Zoom Plugin, a partner-built Claude plugin in Anthropic's knowledge-work-plugins repository, lists the Zoom REST API's regional API URLs:

| Region | API URL |
|---|---|
| Global (default) | `https://api.zoom.us` |
| Australia | `https://api-au.zoom.us` |
| Canada | `https://api-ca.zoom.us` |
| European Union | `https://api-eu.zoom.us` |
| India | `https://api-in.zoom.us` |
| Saudi Arabia | `https://api-sa.zoom.us` |
| Singapore | `https://api-sg.zoom.us` |
| United Kingdom | `https://api-uk.zoom.us` |
| United States | `https://api-us.zoom.us` |
| Vanity account | `https://{vanity}.zoom.us` |

Each base URL is the API URL with `/v2` added, so Singapore's becomes `https://api-sg.zoom.us/v2`. The global URL works for users in any region; regional URLs are for compliance and are not required.